**Does enabling web fetch mean every question goes to the web?**

*I assumed that adding the web fetch tool to a Claude API request makes Claude look things up for every answer. I asked "What are best practices for REST API design?" and nothing was fetched. Is my setup broken?*

Nothing is broken; that is the expected behavior. Web fetch is the tool that retrieves content from specified webpages and PDFs, and a model such as `claude-opus-5-6` doesn't call it for general-knowledge or open-ended questions that refer to no particular page. Your REST API question is exactly that kind, so Claude answers it directly. To see a fetch happen, point the request at a specific document, for example "Summarize this article: `<url>`".